An inventory of Claude Enterprise groups is often more useful when split by origin: those set up in claude.ai in one column, those provisioned by the identity provider in another. The Admin API supplies that split on every group record. Groups made in claude.ai read `direct`, provisioned ones read `scim`, and the field holding either value is named `source_type`.